**Where's the dial for thinking depth on Claude Opus 5.5?**

*Hi! Some of our jobs are hard and some are trivial, so I'd love to tune how deeply Claude Opus 5.5 thinks for each one. What do I set, and what do I get if I set nothing?*

The dial is `output_config.effort`. On Claude Opus 5.5, Claude Opus 5.6 and Claude Sonnet 5.6, that parameter controls thinking depth in the Claude API. It takes the place of a thinking budget or disabling thinking, both of which return a 400 on these models.

With nothing set, all three default to `medium`. Claude Opus 5 differs and defaults to `high`, so state the level explicitly if you want `high` on the newer three. In TypeScript:

```typescript
const response = await client.messages.create({
  model: MODEL_ID, // Opus 5.5
  max_tokens: 16000,
  output_config: { effort: "high" },
  messages: [{ role: "user", content: "What is 27 * 453?" }],
});
```